**Linking Claude API spans to your traces without the Anthropic SDK (Java)**

A Java program that sends raw HTTP requests to the Claude API, or uses a client other than the Anthropic SDK, can still tie API spans into its OpenTelemetry traces. It does so by putting the trace context of the currently active span into the outgoing request's headers. With an `HttpRequest.Builder` named `requestBuilder`, the W3C trace context propagator's `inject` method performs that step:

```java
W3CTraceContextPropagator.getInstance()
    .inject(Context.current(), requestBuilder, HttpRequest.Builder::header);
```